The founder of a bicycle parts company asks her lawyer why a trademark application from two years ago still has no registration, and whether other applications are stuck the same way. The lawyer can run `/ip-legal:portfolio --audit`, part of the ip-legal plugin in Anthropic's claude-for-legal repository, whose registration gaps check is built for this question.

It uses two thresholds. Trademark applications filed more than 18 months ago that are still `pending` in the register are flagged for a status check at the office, since they may need a response to an action. Patents filed more than 4 years ago that are still `pending` are flagged for a prosecution check. The founder's two-year-old application would appear under "TM applications pending >18 months" if the register still lists it as `pending`. The skill does not read office records, so someone must do the check.